**The egress gateway certificate on our Kubernetes cluster is nearing the end of its 825 days. What's the renewal routine for self-hosted Claude Managed Agents, and can sessions keep running?**

Pick a time when no session is running. Then repeat the entire installation step that created the certificate authority and the gateway key. It generates both again, so the `egress-ca.key` file that you deleted earlier isn't needed.

One edit is required. Each of the step's four `kubectl create` lines gets `--dry-run=client -o yaml | kubectl apply -f -` at its end, for example:

```bash
kubectl -n cma create secret tls cma-egress-ca --cert=egress-ca.crt --key=egress-ca.key --dry-run=client -o yaml | kubectl apply -f -
```

Delete the new `egress-ca.key` as the step directs, because anyone holding it can impersonate any website to your sandboxes. Finish by restarting the servers and the gateway.